**Giving colleagues access to a Claude smart report before it's done**

Because a smart report on a Claude Enterprise plan usually needs a few hours to generate, an admin may not want to come back later just to add viewers. The admin can name them up front, during creation or at any point while generation is running. Once the report completes, the chosen people have access right away with no second round of setup. This is called pre-sharing the report.